The pattern in Anthropic's cookbook "Content policy enforcement with Claude" has three parts: a compiler that turns policy clauses into rules, an extractor that reads submissions into typed fields, and an engine that produces the verdict. The cookbook says the pattern isn't tied to any one kind of content and fits anywhere content gets checked against a written policy. Its examples are product listings, ad creatives, comments and reviews, job postings, seller profiles, video and podcast metadata, and marketing copy going through legal or brand review.